The Revnu connector lets Claude delegate strategy and research work to Revnu, an AI growth agent. On the strategy side, its Claude marketplace listing names growth and marketing strategy, along with positioning, messaging and pricing. On the research side, it names market and competitor research and researching potential customers. Revnu carries out the delegated task and reports back in the conversation.